After a coding session that profiled a slow database, Tomás, a data engineer, asks Claude Code to put the findings into a document and the timings into a spreadsheet that his manager can open. Neither can be created in his organization.

Tomás was reaching for Artifacts in Claude Code, a category that includes Claude Docs and Claude Sheets. His organization has Zero Data Retention (ZDR) enabled for Claude Code on Claude for Enterprise, and ZDR disables Artifacts in Claude Code because their content has to be stored on Anthropic-operated infrastructure. The block is automatic and sits in the backend.

Artifacts in chat conversations and Cowork sessions are treated differently. ZDR does not cover them, and they are kept until deleted unless the organization sets a retention period for them.